Signing in with the CLI is the Claude Platform authentication method meant for code that you run on your own computer when you retire a legacy workspace key. A workspace key is the older kind of Developer API key that works in the workspace where it was created and acts as no one. CLI sign-in covers only the local case. A workload with an identity provider should use Workload Identity Federation instead, and other code should use a personal or service account key.